A YouTube creator who wants to change a title, description, tags or privacy setting can do so through Claude, and can also add or remove playlist videos, upload videos, and answer or moderate comments. The marketplace connector that provides these YouTube actions is Windsor.ai for Social Media. Per its listing, the user is asked for confirmation ahead of every change.